During a demo of an investing chatbot, Rafael sees the same stock show a different price each run, and every headline reads like filler. His prototype still uses `mock_tool_execution(tool_name, tool_input)` from the Claude Cookbook recipe "Tool search with embeddings" (November 24, 2025; Python SDK, `claude-sonnet-5-5`, beta header `advanced-tool-use-2025-11-20`). That function exists for demonstration only. `get_stock_price`, `convert_currency` and `get_market_news` return random or placeholder data as JSON strings, while `calculate_compound_interest` computes its result from the inputs. An unknown tool name gets a generic response:

```python
return json.dumps({
    "status": "executed",
    "tool": tool_name,
    "message": f"Tool {tool_name} executed successfully with input: {json.dumps(tool_input)}",
})
```

An unimplemented tool therefore appears to succeed. A real application calls actual APIs or services instead, so Rafael replaces the mock branches before anyone relies on the numbers.